A product manager for a warehouse inventory assistant keeps asking developers in chat whether customers can connect their own organizations to pay for Claude usage yet. Someone even started a spreadsheet to track where the app stands.

The Claude Console already shows this. For Linked billing apps (a beta feature that lets customer organizations link to an app and pay for requests billed to them), the OAuth apps page at https://platform.claude.com/customers/oauth-apps displays one of four statuses:

- **Testing**: the app hasn't been published.
- **In review**: Anthropic is reviewing the app or a change to it.
- **Not approved**: Anthropic reviewed the app or the change and didn't approve it.
- **Active**: the app is live, and any eligible customer can link to it.

The manager is waiting for **Active**. **In review** and **Not approved** can each refer to a change as well as to the app itself.